Frontmatter in a Claude Code plugin agent, the Markdown file that defines a subagent shipped in a plugin, supports these fields: `name`, `description`, `model`, `effort`, `maxTurns`, `autoCompactWindow`, `tools`, `disallowedTools`, `skills`, `memory`, `background`, `omitClaudeMd`, `isolation`, and `color`. It also supports the `cacheTtl` key of `experimental`. One field has a single permitted setting: `"worktree"` is the only valid value for `isolation`.